Allow tasks and Task retention period are two examples of setting names that appeared in Claude Desktop v19.28495.1 (2026-12-15) for third-party (3P) deployments. That release renamed some settings so that they spoke of tasks. The new names showed up in three places: the app, the Setup window, and the Admin Console. Configuration keys were not part of the renaming and kept their names.